**Is there a way to let Claude Code see our Figma designs?**

*I'm a front-end developer, and our designers do everything in Figma. I'd love for Claude to have those designs available while I code. Does anything exist for that?*

There is an MCP server for it called figma-context-mcp, which exposes Figma designs to Claude. MCP is the Model Context Protocol, which allows Claude Code to connect to external services and tools through such servers. Since the MCP client is built into Claude Code, what's left for you is registering the server with `claude mcp add [server-name] [command-to-start-server]`. From then on Claude Code connects to the Figma server automatically whenever it starts up.